"Immediate actions" is the closing checklist of the triage memo that the cease-desist skill in Anthropic's claude-for-legal ip-legal plugin writes about a received cease-and-desist letter. It has five items, covering the legal hold, the matter log, counsel, insurance and escalation:

```markdown
- [ ] Legal hold issued — [yes/no]
- [ ] Matter created in log — [yes/no/TBD]
- [ ] Counsel assigned — [who]
- [ ] Insurance tendered — [yes/no/N-A]
- [ ] Internal escalation — [who/when]
```